**`claude agents --json` and the "Needs input" status**

`claude agents --json` and the agent view both changed their status reporting in Claude Code 2.1.212, released July 17, 2026. Sessions waiting on a sandbox prompt, an MCP-input prompt, or a managed-settings prompt were shown as "Needs input". Those sessions had previously been labeled "Working".

```bash
claude agents --json
```